# Troubleshooting: a mod's shader backdrop shows only the still picture

**Applies to:** Claude Code mods that animate a backdrop in the Desktop app's Code tab by wrapping an `Svg` in a `Shader` element, which needs Claude Code v2.1.326 or later in the Code tab.

**Symptom:** the `Svg` appears, but the shader, the code that computes each pixel's color on the GPU, never draws over it.

**1. Reduced motion.** Rule this out first, since it keeps any shader from running. If you don't need reduced motion, switch it off in your system settings and set **Motion** to **System** under **Settings > General** in the Desktop app.

**2. A broken shader rule.** With the Claude Code CLI, run `claude plugin validate` on the mod's directory and correct the line that the output names.

```bash
cd ~/.claude/skills/
claude plugin validate ./glow
```

**3. Too much work for the GPU.** The message `needs a fast GPU` means the shader is too heavy. Simplify it, beginning with the lines ranked as most costly, until the output reads `runs on any GPU`.

**4. Blocking content in the `Svg`.** Swap the source for this plain rectangle, the `STILL` picture from the `glow` example mod:

```javascript
const STILL =
  '<svg xmlns="http://www.w3.org/2000/svg"' +
  ' viewBox="0 0 1 1" preserveAspectRatio="none">' +
  '<rect width="1" height="1" fill="#1a3a9c"/>' +
  '</svg>'
```

If the shader starts, put your own source back minus whatever blocks shaders, such as a lighting filter or `feTile`.

**5. A shader ran, then stopped.** Once the app halts a shader from any mod for flashing or for running too slowly, no shader starts for up to five minutes. Hold large brightness or color changes to fewer than three a second, or simplify the slow shader. Wait five minutes, then start a new session.